**Fallback models can't read the declining model's thinking, so I figure the reverse holds too: if a conversation returns to the model I first requested, the fallback's reasoning is lost. Correct?**

The first half is right, but the reverse doesn't follow. No permitted fallback model on Claude Platform can read the thinking of the model that declined. Back on the originally requested model, though, Claude reads the thinking of both models: its own and the fallback model's.

There is one exception. Certain model pairs work only on the cloud platforms listed under Preserved thinking, so check your pair and platform there. When a model can't read a thinking block, the API drops it, returns no error, and doesn't bill it.

The recommended practice is still to keep later turns on the model that answered.